"Drafting investor letters and quarterly commentary" is an investor relations use case in Anthropic's guide "The AI investment firm." Claude drafts the letters from four inputs in the reporting pack: performance, attribution, portfolio-company updates and portfolio managers' notes. Once the draft exists, Claude follows a Marketing Rule skill to check it. The guide describes that review as a first-pass check.